**Controlling plugins on every machine that runs Claude Code**

An administrator who wants one plugin policy for all developers, covering what Claude Code installs and what it permits, has to put that policy where each machine reads it. That place is managed settings, which reach a machine as server-managed settings, an MDM policy, or a `managed-settings.json` file. Most of the organization-wide plugin controls are honored only from managed settings, so the administrator writes them there. The resulting rules apply to Claude Code.